Skiers send a rental shop's app snapshots of their bindings with questions in French, German or Italian, and the app must check stock before answering. The developer worries that choosing a cheaper Claude model means losing photos, languages or the inventory lookup.

None of those three forces the choice. Every current Claude model, namely Claude Fable 5.2, Claude Opus 5.6, Claude Sonnet 5.6 and Claude Haiku 5.5, accepts text and image input, produces text output, is multilingual and supports tool use. Tool use covers the stock check: Claude asks to call a custom tool, and the app's code runs it and returns the result. Note that images are listed as input while the output is text, so the app sends a photo and gets a written reply. The developer can decide among the four on speed, capability and price.